**If I set `presigned` to `"passthrough"` under Claude Code's `sandbox.credentials.sigv4`, my presigned URLs will start working, right?**

No. Passthrough changes who refuses the request. For AWS requests signed with a masked credential pair's placeholder access key ID, the keys `streaming` (aws-chunked uploads), `presigned` (presigned URLs) and `sigv4a` (SigV4A signatures) each accept one of two values. With `"deny"`, the sandbox proxy fails the request itself. With `"passthrough"`, the proxy forwards the request still signed with the masked placeholder, so your tool receives AWS's own rejection. The proxy can't re-sign these three forms under either value.

By default `sandbox.credentials.sigv4` is unset, which makes all three forms `"deny"`. The key belongs in user or managed settings.